For `trade-study-report` to consume a batch of CAD variants, the batch has to arrive in exactly the form that skill expects. That form is one row per variant, holding an ID, the parameter values, the computed properties, a status and a document reference, together with the parameters that were varied and the result of the check on whether they drive geometry. The contract is `shared/contracts/variant-manifest.md`, and Step 6 of the design-space-explore skill in Anthropic's Claude for Manufacturing plugin writes this variant manifest.